A warehouse label printing service has Claude adjust its template files, and the developer's first version passes every value Claude sends straight into a file write. The Claude API's text editor tool (`str_replace_based_edit_tool`) fits the job, but its implementation should validate all inputs to prevent unintended changes to files.

The values arrive in the `input` of a `tool_use` block, Claude's request to run a command. Each command has defined parameters that the application can check before acting:

- `view` takes `path` and an optional `view_range` of two integers, which applies only to files.
- `str_replace` takes `path`, `old_str` and `new_str`.
- `create` takes `path` and `file_text`.
- `insert` takes `path`, `insert_line` (0 for the beginning of the file) and `insert_text`.

The tool is client-side, so these checks belong in the label service's own handler, ahead of the code that modifies a template.